A freelance architectural photographer needs introduction emails for several design firms but has not linked any email account to Claude. She worries that the result will be only half useful. In Anthropic's small-business plugin, the outreach-composer skill covers this case: without a mail connector, meaning a link between Claude and the owner's email service, it runs draft-only. Claude writes the messages and formats the copy so that it can be pasted anywhere.

The skill describes draft-only as "a complete outcome, not a degraded one," on the grounds that plenty of owners prefer to send from their own email client anyway. The photographer pastes each message into the mail program she already uses and sends it from there.